**Task-specific evals with a realistic distribution**

Task specificity is one rule of thumb in the Claude Cookbook recipe "Building evals" (March 3, 2024). An eval is a set of test prompts whose outputs from Claude are scored. The recipe advises making that set specific to your own task whenever possible. It also advises that the distribution within the eval approximate the real-life distribution, both in the questions asked and in how difficult those questions are.